To accept the terms that let a company offer Enterprise Frontier Safeguards (EFS) through Claude Platform on AWS or Claude Models on Google Cloud (Anthropic managed), the person acting must be an admin. That admin visits platform.claude.com/settings/grants in the Console, which is the Grants or Programs page, and clicks **Open Verification Portal** there. What follows is platform-specific: an AWS admin uses the instructions for Claude Platform on AWS, and a Google Cloud admin uses those written for that platform.